A teacher at a small rural school plans on Sunday night for Monday morning and has no time to track down special supplies. He needs a lesson he can teach with what is already within reach.

The "classroom-ready" rule in the output contract of Anthropic's `k12-lesson-plan-creation` skill says the lesson runs on what the teacher already holds. Every Materials item must be one of three things:

- a page the package ships
- equipment the classroom has
- a sourced resource with its access path stated

For a sourced resource, the access path means the exact title and source, plus a link when one could be confirmed. Anything harder to get stays out of the lesson unless the teacher steered toward it. A printable that the lesson depends on ships with the package, so he does not have to make it himself.